`subject_prefix` has two modes on a Workload Identity Federation rule, the resource that decides which JWTs can be exchanged for Claude API tokens. Written plainly, as in `system:serviceaccount:prod:worker`, the value is an exact match despite the word "prefix" in the field name. Adding a trailing `*` turns it into a prefix match. When neither mode expresses what you need, put a Common Expression Language (CEL) expression in the rule's `condition`, which exists for complex logic.